Three outbound needs appear on the checklist for a fitness studio's class-scheduling agent: installing libraries, talking to the tool servers it is configured with, and calling one booking API. Everything else should stay closed. A Claude Managed Agents environment, the reusable template for the agent's containers, expresses this with the deny-by-default `limited` network policy, one field per need:

```json
{
  "networking": {
    "type": "limited",
    "allow_package_managers": true,
    "allow_mcp_servers": true,
    "allowed_hosts": ["api.example.com"]
  }
}
```

`allow_package_managers` permits registries such as PyPI and npm, `allow_mcp_servers` permits the agent's configured MCP server endpoints, and `allowed_hosts` names individual hosts. All three fields are optional, so the developer includes only those the job uses. Both boolean fields default to `false`, which means omitting one leaves that kind of access closed. The entry `api.example.com` matches that exact host only.